# Troubleshooting Inference hooks sensitivity label rules

These entries apply to file checks (beta) in Inference hooks for Claude Enterprise. An AI security server receives a file frame for each covered upload and uses `file.sensitivity_labels.type` to allow or deny it by Microsoft Purview sensitivity label.

## A file carrying a sublabel of a blocked label was allowed

A `found` answer comes with `labels`, a list of at most 16 entries, and your rule denies when a `label_id` equals a GUID it blocks. The file records only the label actually applied, so blocking the parent isn't enough. Add each sublabel's GUID. Microsoft's "Create and configure sensitivity labels and their policies" page shows how to list them.

## The answer was `found`, but nothing matched

`found` doesn't guarantee a full list: `labels` can be partial, or even empty. The file might still bear one of your labels. Route an empty list to whatever policy you use for unlabeled files.

## An encrypted file passed although the rule denies `unreadable`

Encrypted files don't all produce that answer. Expect `found` for a PDF that opens with no password and `not_applicable` for an encrypted ZIP file, in the normal case. Check which branch of your rule handled the upload.

## File text reaches the server with **Send file content** off

That switch governs file frames only. **Check prompts and tool calls**, on by default, also sends prompt frames, and one of them can include text extracted from a file you allowed. Switching it off ends that flow. The cost is that members' prompts, tool calls, and text that an app inserts in a message stop arriving, so none of them gets checked. Organizations on a HIPAA-ready Enterprise plan, and a few other organization types, can't turn that switch off or use the file settings.